**Can I leave `temperature` at its default value on Opus 4.7 and be safe?**

Our wrapper around the Claude API always sends `temperature`, even when nobody customizes it. I figured the default value would be harmless on Claude Opus 4.7.

**Answer:** No. Claude Opus 4.7 and later Opus models return a 400 for any request that carries `temperature`, `top_p` or `top_k`, and the default value counts too. The presence of the field triggers the error, so your wrapper has to omit it altogether for these models.

If you use the `anthropic` Python SDK 1.x, routing the value through `extra_body` won't help. That option merges the field into the request JSON as-is, so Opus 4.7 still receives it and still answers with a 400.